**So if the Nano Banana edit keeps coming out mangled, Claude retries a couple of times on its own and then brings me in?**

That's how the QuickDesign skill sets it up. Claude is told to use 1-2 silent regenerations to fix obvious anatomy problems in a banana edit (an image edit made with Nano Banana) before involving you. The skill's reasoning is that retries are cheap, about 12 credits each, while "the user's attention is not." The retries don't go on indefinitely. If the third generation still has issues, Claude surfaces both problem versions so that you can decide which path to tweak, which spares it from guessing at your preference.